**Is "async compaction" a separate Claude API feature?**

*A teammate keeps saying "async compaction." Is that a different endpoint with its own summary format?*

No. It is another name for background compaction, a beta pattern on the Claude Messages API (header `compact-2026-09-04`). You ask for an on-demand summary of the conversation, returned as a compaction block, and you let the conversation carry on with its full history until that block comes back.

Compared with the regular compaction loop, two things differ: the summary request runs alongside the conversation, and the swap into your history is deferred until the block arrives. The request you send, the block you receive, the way you continue from the summary, and the handling of a missing summary or an error all stay the same.